**How to rotate a Workspace's customer-managed key material**

Fresh key material for a Claude API Workspace that uses a customer-managed encryption key (CMEK) comes from rotating the underlying key in the organization's cloud KMS. The ID that the Workspace references does not change during that rotation. Pointing the Workspace at another key is not possible, since the field holding the ID can be written only once. That field is `external_key_id` in the beta Update Workspace method, `POST /v1/organizations/workspaces/{workspace_id}`.